Tom teaches creative writing to teenagers and wants Claude to produce a sample story for class. He knows what the finished piece must look like: short enough to read aloud, with a moment that shows the hero's gift and someone else in the scene. He keeps regenerating and hoping.

Quality guidelines fit his need. They are a list, placed in the prompt, of the qualities the output should have. They control attributes such as length constraints, structural requirements and content specifications. Tom can write one of each:

```
Write a short story about a character who discovers a hidden talent.

Guidelines:
1. Keep under 1,000 words
2. Include a clear action that reveals the character's talent
3. Include at least one supporting character
```

The first line constrains length, the second sets a structural requirement, and the third specifies content.